**`⧉ Selected N lines from <file>` in Claude Code with JetBrains IDEs**

The transcript line `⧉ Selected N lines from <file>` shows that the Claude Code CLI attached editor context to your prompt. While connected to a JetBrains IDE, the CLI includes the current editor selection and the path of the active file on each prompt you send. To exclude a sensitive file such as `.env`, add a `Read` deny rule for its path. Claude Code applies that rule to the selected text and the open-file notice on a best-effort basis only.